**Q: After upgrading our PR automation to Claude Code Action v1.0, the progress comments we used to see on each run disappeared. What happened, and can I get them back?**

That is the v1.0 default. Automation mode, meaning a workflow that supplies the `prompt` input, doesn't create tracking comments by default, in order to reduce noise. Set the new input `track_progress: true` to restore them. It forces tag mode with tracking comments and brings back the progress indicators of v0.x agent mode. It works only on certain pull request and issue events and causes an error on unsupported ones.

```yaml
- uses: anthropics/claude-code-action@v1
  with:
    track_progress: true # Forces tag mode with tracking comments
    prompt: |
      REPO: ${{ github.repository }}
      PR NUMBER: ${{ github.event.pull_request.number }}

      Review this PR for security issues
    anthropic_api_key: ${{ secrets.ANTHROPIC_API_KEY }}
```